Daniel's calendar widget picks up Claude's colors, but its typeface never changes to match the chat. The widget is an MCP App running in Claude's sandboxed iframe, and his TypeScript already passes `styles.css.fonts` from the host context to `applyHostFonts`, the `@modelcontextprotocol/ext-apps` helper that injects the host's `@font-face` rules.

The missing piece is on the server side. Those rules point to Anthropic Sans files served from `https://assets.claude.ai`, and `applyHostFonts` can load them only if the UI resource's content security policy allowlist, `_meta.ui.csp`, lists that origin in `resourceDomains`. He adds it to the resource contents returned from `registerAppResource`:

```ts
_meta: {
  ui: {
    csp: { resourceDomains: ["https://assets.claude.ai"] },
  },
},
```

One caution applies to anything else he might add. Origins in `resourceDomains` are also added to `script-src` and `style-src`, so the list should hold only origins he trusts to serve executable code.